**Q: Registering a CA certificate for my MCP tunnel feels like paperwork. What does it actually gate?**

It gates the connection itself. On Claude Platform, an MCP tunnel (research preview) links a workspace to private Model Context Protocol servers, and its transport runs on Cloudflare's network. Anthropic will not connect to a tunnel that has no certificate authority (CA) certificate registered. The result is that request and response payloads are always encrypted while they cross Cloudflare: before registration Anthropic doesn't connect, and afterward traffic travels inside TLS that ends at the proxy in your network. That encryption protects payloads only. Cloudflare still receives connection metadata, such as connection timing and byte volume.